**Q: I fixed a mistake in a Claude plugin I published to our organization last month. I edited my copy, so will everyone pick up the fix the next time they use it?**

No. Automatic updates at next use apply to plugins you share with specific people or groups. A plugin published to the organization's library on a Team or Enterprise plan is managed by the organization, and the way to update it is to publish it again.

The new version goes through the same review as the first one. Until that update is approved, everyone who uses the plugin stays on the previously approved version, so your fix reaches them only after approval.